Alerting logic for preserved-thinking failures in the Claude API needs a stable signal: a diff of consecutive requests, confirmed by the `input_transformations` response field. One tempting signal does not qualify. It is a response header that shows up on only some thinking-block drops and some `error`-mode 400s, that can be missed when streaming, and that Anthropic has not published and may alter or withdraw with no notice. That header is `anthropic-thinking-prefix-mismatch`; read it for extra confirmation if present, and keep your code working without it.